Copying every entry from an agent's tool list into the local SDK helper seemed tidy to a developer building a genealogy-research assistant in TypeScript. The list holds two of her own lookup functions plus the built-in shell and file tools. With the Claude Managed Agents session tool runner, the SDK component that executes tool calls on your machine, only part of that list belongs there.

She should give the runner every custom tool that this client answers, which means both lookup functions. The agent toolset, `agent_toolset_20260401`, is different. It supplies `bash`, `read`, `write`, `edit` and others, and on a `cloud` environment Anthropic runs them in the session's container. On a cloud environment the agent toolset must never be given to the runner, because the sandbox's commands would then also run on her laptop.